**Packaging a garbled argument string for the Claude API (Python)**

Raw tool arguments that fail to parse after fine-grained tool streaming can contain quotes and other special characters, and hand-built strings would escape them wrongly. Let the JSON library serialize a one-key wrapper, then place the resulting string in a four-field block:

```python
import json

raw_input = '{"city": "Par'
error_block = {
    "type": "tool_result",
    "tool_use_id": "toolu_01A09q90qw90lq917835lq9",
    "is_error": True,
    "content": json.dumps({"INVALID_JSON": raw_input}),
}
```

That block is the error `tool_result` returned to Claude, and the ID is the one belonging to the failed call. Skip it for a strict tool call left open, which the next request excludes.